Next quarter's budget for a game-store review summarizer already assumes a smaller Claude API bill. The manager took a saving measured in one of Anthropic's published cost-optimization runs and subtracted it, and now asks the developer to confirm the line.

The developer cannot confirm it yet. Figures from those published runs give the direction of an effect and its rough size. They are not guarantees, so they support "this lever should lower spend, and is probably worth trying early" but not a committed amount.

A number becomes true for the summarizer only through validation on the summarizer itself, which is the job of Step 3 in the `/claude-api cost-optimize` workflow. The developer records a baseline cost per completed summary, applies the lever, measures again while checking quality, and gives the manager that measured result in place of the published one.